**Accepted the EFS terms, and the list's `data` is still empty**

*I thought accepting the terms was all the eligibility list download required. What else is there?*

The terms are one of two requirements. To download the Enterprise Frontier Safeguards (EFS) eligibility list, your organization must also be approved to offer EFS. The credential matters as well: it can't be one from your platform's internal organization.

Go through those three points whenever the request for the newest list version returns a 404 error or an empty `data` list. If the 404 continues or the list is empty, bring it to your Anthropic account team.

One exception applies. A platform whose customers apply to Anthropic directly doesn't get the list at all, and its 404 on the newest version is expected.